**Q: Can't assign @claude to an issue. Private repo, owned by our org. Why not?**

A: A private organization repository only lets you assign issues to users who belong to your own organization, and Claude isn't one of them. That is why the assignment fails when you use the Claude Code GitHub Action (anthropics/claude-code-action) there.

The action's FAQ gives the workaround: make a custom user for this case. The limitation is tied to private organization repositories. In a public repository, you should be able to assign an issue to Claude without trouble.